Support teams that want Claude to automate their customer support workflows in Zoho Desk, including work on tickets, contacts and knowledge base articles, have a plugin built for that purpose in the Claude marketplace. It supplies MCP tools for those tasks, carries the tagline "Zoho Desk MCP for Customer Support Automation", and is listed simply as Zoho Desk.